`default_headers={"anthropic-workspace-id": "wrkspc_..."}` is the constructor argument that gives an Anthropic Python SDK client its workspace ID. It is used when the Claude API key is not scoped to one workspace. The argument takes a dictionary: the entry's name is the header `anthropic-workspace-id`, and its value is the ID of the workspace, shown here with the placeholder `wrkspc_...`.

```python
import anthropic

client = anthropic.Anthropic(default_headers={"anthropic-workspace-id": "wrkspc_..."})
```